**`web_search` under organization-level settings**

`web_search` in a Claude Managed Agents session (beta header `managed-agents-2026-04-01`) obeys the web search settings that the organization keeps on the Capabilities page of the Claude Console. With web search disabled by an administrator, each call hands the agent an error result, and the session carries on. With domain restrictions set by the organization, a search result reaches the agent only when those restrictions and the agent's own per-tool lists both permit it.